A new support engineer looks at a teammate's saved Datadog search and can't tell why some terms begin with a symbol and others don't. The datadog-api skill's reference, in Anthropic's claude-tag-plugins repository, shows the log query syntax with this example:

```
service:web status:error @http.status_code:>=500 "exact phrase" -excluded
```

The rule is that an `@` prefix marks a log attribute, while no prefix marks a reserved field. The reserved fields are service, status, host and source. In the example, `service:web` and `status:error` use reserved fields, so they have no prefix. `@http.status_code:>=500` refers to a log attribute and so begins with `@`. The example ends with a phrase in quotation marks and a term preceded by `-`. When he writes his own search, the string goes in `filter[query]` on `GET /api/v2/logs/events`.